**Tunnel token and CA certificate in a manual deployment**

The tunnel token is a secret that you retrieve yourself when deploying an MCP tunnel on Claude Platform (research preview) without programmatic access, that is, without Workload Identity Federation provisioning credentials for you. Reveal it with the eye icon next to **Token** on the tunnel detail page in the Claude Console. This mode also needs a CA certificate that you generate and register on the tunnel, in addition to the tunnel ID and domain.